**Time horizons in the Garvan Institute's genomics work with Claude**

Anthropic's Q&A with researchers at the Garvan Institute of Medical Research refers to several points and spans of time. Some are dated events, some describe conditions at the time of the interview, and some are aims or predictions.

**March 2026 (event).** Anthropic announced its collaboration with Garvan, supporting the institute's genomics research through a significant investment in Claude credits.

**Every week (condition).** New disease genes are published at this pace, according to Professor Daniel MacArthur of the Centre for Population Genomics.

**Many years (condition).** MacArthur said a family may wait this long for reanalysis when a first genetic test gives no answer. The explanation for a child's condition might have been sitting there for a couple of years without anyone having the time or capacity to look.

**24 hours a day (design goal).** With Anthropic, the Murdoch Children's Research Institute and the Victorian Clinical Genetics Service, MacArthur's team was building towards teams of AI agents that work around the clock. Each agent would specialise in one kind of information, such as population databases, clinical registries or published literature, and human curators would be updated whenever something could bear on a child's case.

**Hours (aim).** The AI tools under construction were meant to give families answers "not in years or even weeks, but ideally in hours," in MacArthur's words.

**A child's adulthood (forecast).** Professor Joseph Powell of Garvan, whose son was then in primary school, predicted that effective treatments for the vast majority of diseases affecting society today will exist by the time the boy is an adult. He attributed his confidence to the acceleration at the intersection of genomics and AI.